**Plugin says `pass`. Is the newest version cleared?**

*Claude Enterprise, scanning on. `latest_version_id` and `served_version_id` differ, and the plugin's `content_scan` shows `pass`. Which version is that verdict for?*

It belongs to the served version, the one members get. The plugin object in the Plugins API shows no other version's scan, so that `pass` tells you nothing about a version that is waiting, meaning stored while its content scan decides whether it is served. Request the waiting version directly; it is normally the newest one:

```
GET /v1/organizations/plugins/{plugin_id}/versions/{version}
```

Read `content_scan` from that response. Avoid polling for the two pointers to match, since a waiting version might never be served, for instance when its scan fails or an upload cancels the wait.